**Q: I maintain an MCP extension that just went from Experimental to Beta. I used to rewrite things whenever I liked. Is breaking stuff now forbidden?**

It's not forbidden, but expectations are tighter. At the Experimental stage, a Model Context Protocol extension may change anything at any time. In Beta you should favor additive changes, for instance new optional fields or capability flags in the extension's settings object.

Breaking changes, meaning those that make existing implementations fail or misbehave, are still allowed in Beta under some conditions. They should be rare and batched together. Announce them first in the Working Group or Interest Group associated with the extension, and record them in a changelog.